A graduate student in ecology, Tendai, has a handful of Python functions that query a species database. He wants to offer them as tools on an MCP (Model Context Protocol) server but dreads writing a description and an input schema by hand for each one.

FastMCP removes that chore. It is a high-level framework for building MCP servers, provided by the official MCP Python SDK. The Python MCP Server Implementation Guide in Anthropic's mcp-builder skill lists three things it provides. It generates each tool's description and inputSchema automatically from function signatures and docstrings. It integrates Pydantic models for input validation. It registers tools through a decorator, `@mcp.tool`. For Tendai, the work becomes writing typed signatures and docstrings, then decorating each function:

```python
@mcp.tool(name="tool_name", annotations={...})
async def tool_function(params: InputModel) -> str:
    # Implementation
    pass
```